A marketing agency has dozens of copywriting agents on a self-hosted Managed Agents server and selected all of them for automatic session review. By afternoon, reviews stop and the page shows **Couldn't check any sessions** along with a notice about a limit.

The notice, "Risk detection limit reached", means risk detection hit its daily spend limit. That limit resets at 12:00 AM UTC, so the immediate step is to wait until then. After the reset, someone can click **Run check**, or the team can let the daily check run on its own.

For a lasting fix, an administrator can select fewer agents, which helps keep checks under the limit. The agency might keep its client-facing agents selected and drop the experimental ones. A check that reaches the spend limit also sends no email about flagged sessions, so a quiet inbox that day is expected.